`query()` in the Python Agent SDK, when used as a single-shot call with one prompt, raises an exception after it yields an error result. Hitting the `max_turns` limit set in `ClaudeAgentOptions` is one such case. The `async for` loop over the messages should therefore sit inside a `try` block with `except Exception as error`, so the application can report how the session ended.

```python
try:
    async for message in query(
        prompt=prompt,
        options=ClaudeAgentOptions(max_turns=20),
    ):
        ...
except Exception as error:
    print(f"Session ended with an error: {error}")
```